Code that logs how Claude got to a support ticket's label has to cope with two outcomes. Some Claude API responses contain a `thinking` block holding a summary of that process, and others have none, since a simple ticket may be classified without any thinking. The Python helper below takes a response and returns `None` in the second case:

```python
def first_thinking_block(message):
    return next(
        (block for block in message.content if block.type == "thinking"), None
    )
```

To receive these summaries, the classification request sets `thinking: {"type": "adaptive", "display": "summarized"}`.